On some days the grant summaries come back exactly right, and on other days half the sections are thin or out of order. Tomás, a developer at a small nonprofit, generates them through the Claude API with a prompt that has grown to two pages of instructions. He keeps rerunning it and hoping for a good draw.

Inconsistent results from a long prompt are a sign that a chaining workflow would help. Chaining means dividing one big task into smaller steps that run one after another, each building on the last. The pattern is especially valuable for complex tasks or long prompts that Claude struggles to handle consistently. Tomás can cut his two pages into separate requests, such as gathering the project facts, outlining the summary and then drafting it, with each result passed to the next request.